**Q: Getting a Zoom webinar's SIP URI is just a read, so it's a GET request, isn't it?**

It is a POST. The Zoom Meetings API gets a webinar SIP URI with passcode through `POST /webinars/{webinarId}/sip_dialing`, even though the operation ID, `getWebinarSipDialingWithPasscode`, begins with "get". The Zoom plugin's reference in Anthropic's knowledge-work-plugins repository lists it alongside two other operations on a single webinar:

```
POST /webinars/{webinarId}/sip_dialing
POST /webinars/{webinarId}/invite_links
GET  /webinars/{webinarId}/tracking_sources
```

The `invite_links` request creates the webinar's invite links, and its operation ID is `webinarInviteLinksCreate`. The `tracking_sources` request gets the webinar's tracking sources under the operation ID `getTrackingSources`, and of these three it is the only GET.